**A company-wide floor that teams can add to**

At an online bookshop, Amara leads the security group. She wants someone from her group to approve every edit to the review instructions, in any repository, while teams keep their own requirements for those files too.

In Claude Approvals, she writes the rule in the organization policy, the `.claude/approvals.yml` in the config repository, and marks it `nested: inherit`. A pull request then has to meet both the organization's rule and the repository's rules. With the default, `overwrite`, a repository's own rule with a `verdict` that applies to the file would replace hers, even a looser one.

```yaml
# .claude/approvals.yml, in claude-config, under rules
  - purpose: "A change to the review rules takes someone from security."
    paths: ["org:**/.claude/**", "org:**/REVIEW.md"]
    nested: inherit
    verdict: { claude: comments, seats: [{ count: 1, from: [acme/security, "!pr/authors"] }] }
```